Imagine a classification job on the Claude API that ran with no thinking and is then pointed at a different Claude model, prompts unchanged. Its billed output tokens may go up if the new model is one whose thinking cannot be turned off. The increase is a possibility to check for during migration and is not certain for every workload. On such always-on-thinking models, the main way to govern how much is spent on thinking is the effort parameter, `output_config.effort`.